If you want to change how a skill in Claude works and that skill came from the directory, you can't edit it in place. Instead, download a copy of the skill, make your changes, and upload the result as your own. The workaround is needed because directory-installed skills have view-only status, which allows use but blocks edits to their contents.